Felix is sketching the logic of a chat tool that talks to Model Context Protocol (MCP) servers. He wonders whether the suggestions for an argument are fetched once, when the field opens, or whether they change while the person is typing.

In MCP's completion message flow, the exchange repeats. When the user types an argument, the client sends a `completion/complete` request, and the server replies with completion suggestions. When the user continues typing, the client sends another `completion/complete` request, and the server replies with refined suggestions. Each request carries the argument's current `value`, meaning the text typed so far. Felix should therefore plan for several requests per field. Clients SHOULD also debounce rapid completion requests, so fast typing need not trigger a call for every keystroke.